Martín Cooper's history viewer groups an agent's note changes by file name, and it crashes on one entry whose file name is `null`. He guesses that the entry is a deletion, but deletions elsewhere display fine.

The entry is a redacted version. In results from List Memory Versions, a beta endpoint of the Claude API, `path` is the memory's path at the time of the write, and it is `null` if and only if `redacted_at` is set. On such a version, `redacted_at` holds the time of redaction in RFC 3339 format, and four fields are `null`: `content`, `path`, `content_size_bytes` and `content_sha256`. Redaction leaves `created_by` unchanged.

Martín checks `redacted_at` first. When it has a value, his viewer shows a placeholder row with the redaction time and, if one was recorded, the author from `created_by`.